# Postmortem: a formatting reminder that broke tool continuations

**System.** A support assistant on the Claude API offers web fetch, a server tool that the API runs, and a client tool that our own code runs to look up orders.

**Change.** We appended a text block, "Keep the answer short", after the `tool_result` blocks in the user message that answers a `tool_use` response.

**Failure.** When Claude called `web_fetch` directly in the same turn as our tool, the fetch was still pending while we ran our part. Those continuation requests returned a 400 `invalid_request_error` of this form:

```text
`web_fetch` tool use with id `srvtoolu_01HxbWnMRmbWyMfUtJKC45rA` was found without a corresponding `web_fetch_tool_result` block
```

**Cause.** Any block placed after the results signals to the API that the assistant turn has ended. The turn then closed with an unresolved server tool call.

**Failed first fix.** Moving the reminder in front of the results triggered an earlier check, the client tool error:

```text
`tool_use` ids were found without `tool_result` blocks immediately after: toolu_01PjgRJLbXrXEMZwDNYLnBqk. Each `tool_use` block must have a corresponding `tool_result` block in the next message.
```

The same error appears when the message answers only some of the client `tool_use` IDs or carries no `tool_result` blocks.

**Resolution.**

1. The follow-up user message now holds `tool_result` blocks and nothing else, one for each client `tool_use` block.
2. Extra input for Claude waits until the turn completes and goes out as its own user message.
3. The stored history keeps the exchange whole and in order: the first response as an `assistant` message, the `tool_result` user message, and the following response as a second `assistant` message. Any later input is appended after those three, exactly as with other tool-use exchanges.